A hosting option, in Claude in Microsoft Foundry, is a setting chosen while a Claude deployment is being configured, and it has two values. Hosted on Azure places inference on Azure infrastructure. Hosted on Anthropic places inference on Anthropic infrastructure. Neither value changes the operator: the inference service is run by Anthropic in both cases. The label "Hosted on Azure" therefore describes the location of the infrastructure and does not mean that Microsoft operates the Claude service.